**Q: My veloVI run finished without errors and the plots look pretty, but honestly, how do I know whether the velocity is any good?**

Check it against three signs. According to the veloVI reference in the scvi-tools skill of Anthropic's bio-research plugin, a good RNA velocity signal has these features. First, the streamlines, drawn on the embedding with `scv.pl.velocity_embedding_stream`, follow the expected differentiation. Second, latent time, the pseudotime obtained from velocity, correlates with known biology. Third, the phase portraits, plotted for specific genes with `scv.pl.velocity`, show clear dynamics.

The first two checks compare the result with what is already known or expected about the cells, while the third looks at individual genes. The reference contrasts this picture with a poor signal, marked by random or chaotic streamlines and no correlation with known markers.